# User profiles in the Claude API and how they change over time

A platform built on the Claude API often serves other parties, such as the people who use its product or companies to which it resells Claude access. The API can keep a record of each such entity. That record is a user profile, represented as a `BetaUserProfile` object whose `type` is `"user_profile"`.

A profile connects to actual traffic through a header. When the platform sends a Messages, Message Batches or token counting request on behalf of an entity, it can put the profile's `id` in the `anthropic-user-profile-id` header, and the request is then attributed to that entity.

Details about a customer change, and the Update User Profile endpoint, part of the beta API reference, handles those changes:

```
POST /v1/user_profiles/{user_profile_id}
```

The update is partial. Fields included in the request body are changed, and fields left out keep their current values, so a caller does not need to resend the whole record.

The response is the `BetaUserProfile` object. Its fields include:

- `id`, `type`, `name` and `access_type`
- `metadata`, `external_user_details` and `policy_attestations`
- `enforcement_status`, `enforcement_actions` and `programs`
- the timestamps `created_at` and `updated_at`

The nested `external_user_details` object holds what the platform states about the entity. It contains `account_status`, `country`, `email_hash`, `entity_type`, `name_hash`, `onboarded_at` and `reference_id`. A profile for a business customer might show `"entity_type": "business"`, `"country": "US"` and `"reference_id": "user_12345"`.